**Must region and workspace come from environment variables, or can my Ruby and PHP code pass them in for Claude Platform on AWS?**

Either approach works in both SDKs. To pass them explicitly in Ruby:

```ruby
client = Anthropic::AWSClient.new(aws_region: "...", workspace_id: "...")
```

And in PHP, with camel-case named arguments:

```php
$client = new Anthropic\Aws\Client(awsRegion: '...', workspaceId: '...');
```

Alternatively, set `AWS_REGION` and `ANTHROPIC_AWS_WORKSPACE_ID` in the environment and construct with nothing: `Anthropic::AWSClient.new` in Ruby or `new Anthropic\Aws\Client()` in PHP.

You do have to supply both values one way or the other. Claude Platform on AWS has no default fallback for the region or for the workspace ID, which is the value that routes requests to your Claude workspace.